A `WebFetch(domain:host)` permission rule, which Claude Code can apply to commands in its Bash sandbox, names a domain in one of two forms: an exact host such as `example.com`, or a subdomain wildcard such as `*.example.com`. A host here is a website or server identified by its domain. Avoid placing the wildcard later in the name, as in `example.*`, because the sandbox can ignore it.